**We deploy with Docker Compose. What identifying details go to Anthropic at connect time, and would Helm be any different?**

When the tunnel client of a Claude Enterprise MCP tunnel connects, it sends Anthropic the tunnel ID, the names that you gave your routes, and the versions of the tunnel client and the proxy. A route is the path along which the proxy forwards a request to an MCP server's internal host and port. If you called one `docs`, Anthropic receives the name `docs`.

Helm adds one item: the version of the chart. That value is sent only if you deploy with Helm, so a Docker Compose deployment reports the tunnel ID, route names, and the two component versions, with no chart version.